To reproduce a customer's bug report, a theater box office developer wants to rerun a chat without calling the live seating system. The Claude Messages API accepts the whole exchange in one request of three messages: a user turn with a `search_result` block and the question, an assistant turn with optional text and a `tool_use` block, and a user turn whose `tool_result` holds another `search_result`. Claude's next reply can answer from both results and cite both. In Python:

```python
client = Anthropic()

seat_tool = {
    "name": "search_seating",
    "description": "Search seat availability",
    "input_schema": {
        "type": "object",
        "properties": {"query": {"type": "string", "description": "The search query"}},
        "required": ["query"],
    },
}

def result(source, title, text):
    return {
        "type": "search_result",
        "source": source,
        "title": title,
        "content": [{"type": "text", "text": text}],
        "citations": {"enabled": True},
    }

response = client.messages.create(
    model="claude-opus-5-6",
    max_tokens=1024,
    tools=[seat_tool],
    messages=[
        {"role": "user", "content": [
            result("https://example.com/show", "Show Notes", "The play runs two hours."),
            {"type": "text", "text": "How long is the play, and are balcony seats left?"},
        ]},
        {"role": "assistant", "content": [
            {"type": "text", "text": "Let me check the seating."},
            {"type": "tool_use", "id": "toolu_01A09q90qw90lq917835lq9",
             "name": "search_seating", "input": {"query": "balcony seats"}},
        ]},
        {"role": "user", "content": [
            {"type": "tool_result", "tool_use_id": "toolu_01A09q90qw90lq917835lq9",
             "content": [result("https://example.com/seats", "Seating", "Twelve balcony seats remain.")]},
        ]},
    ],
)
```

Both results must share one citation setting, or the request fails.